Dmitri keeps hundreds of cloned projects side by side in one folder on a Linux machine. His settings are only a few lines long, yet running a restricted command there fails for having too many arguments.

In Anthropic Sandbox Runtime (srt), the mandatory deny paths, sensitive locations that are always write-protected, count toward bubblewrap's 9000-argument limit even though no configuration list contains them. Each git repository directly inside a writable working directory costs four mounts: its hooks, its config, and the two directories above them. Some 730 repositories reach the limit unaided, and the error reports how many arguments belong to these paths.

Dmitri can run the command from a directory holding fewer repositories, or have `allowWrite` name fewer of them. He could also lower `mandatoryDenySearchDepth`, but that leaves the deeper ones unprotected.